**When I added a plugin marketplace in Claude Desktop (our company uses the 3P setup), I noticed a "Sync automatically" toggle. What happens if I leave it on?**

That switch appears in Claude Desktop 20.12914.0 or later on third-party (3P), for marketplaces that a user adds outside **Code**. With **Sync automatically** on, Claude Desktop refreshes the marketplace's plugins after every launch and then roughly once a day. It doesn't ask first, and a refreshed plugin can arrive with new hooks and programs.

The starting position depends on when the marketplace was added. In the window where you add a marketplace, the switch begins in the on position. Marketplaces that you added before the update have it off.